A support-ticket classifier has always set `temperature` to 0.2. Its developer, evaluating Claude with an official OpenAI SDK, switches the model to `claude-opus-4-7` and gets a 400 error on every ticket.

The sampling settings are responsible. In the OpenAI SDK compatibility layer, which lets OpenAI SDK code call the Claude API, Claude 4.7 and later models and Claude Mythos Preview reject a `temperature` below 1 and a `top_p` other than `0.99` with a 400 error. The fix is to omit both fields:

```python
import os
from openai import OpenAI

client = OpenAI(
    api_key=os.environ.get("ANTHROPIC_API_KEY"),
    base_url="https://api.anthropic.com/v1/",
)
response = client.chat.completions.create(
    model="claude-opus-4-7",
    messages=[{"role": "user", "content": "Classify: my refund is late."}],
)
```

This Python request to Claude Opus 4.7 sends neither field. She should also check any shared helper that adds sampling values automatically.